A brand new context window is an alternative to compaction when Claude's context is cleared partway through a long task. Compaction condenses the existing context as it nears its limit so that work can continue, whereas a new window has Claude work out where things stand from files. Claude's latest models, as described in Anthropic's guidance for current models including Claude 4.6 and later models and Claude Haiku 4.5, are extremely effective at discovering state from the local filesystem. In some cases that strength makes starting fresh preferable to compacting.